**Can XML tags control how Claude formats its output?**

*I use XML tags to organize my prompts. Do they also work for shaping the response?*

They do. The technique is called an XML format indicator: you ask Claude to write part of its response inside a tag that describes the format you want. It is one of the particularly effective ways to steer output formatting on current Claude models, which include Claude 4.6 and later and Claude Haiku 4.5. To get paragraphs of prose, try:

```text
Write the prose sections of your response in <smoothly_flowing_prose_paragraphs> tags.
```

In this example the tag name, `smoothly_flowing_prose_paragraphs`, spells out the desired style, and the instruction says which parts of the response belong inside it, namely the prose sections.